**Q: Members want to move their old Claude Science app projects into Claude. Which admin switches control that?**

There are up to two. In **Organization settings > Claude Science**, if you see **Allow members to add previous Claude Science app work**, make sure it's on. That lets members add their work from the standalone app and keep working on it in Claude.

If you use custom roles, also go to **Organization settings > Roles** and, if you see **Add previous Claude Science app work**, turn it on in the roles that need it.

Members then choose their projects at claude.ai/move-claude-science, from the computer where they used the app. Members of organizations with HIPAA compliance enabled can't add work after March 31, 2027.